Effort, the parameter that sets how many tokens Claude spends on a response, has stable status on every platform that lists it:

- Claude API
- Amazon Bedrock
- Amazon Bedrock (bedrock-runtime)
- Claude Platform on AWS
- Claude Models on Google Cloud (Anthropic managed)
- Claude Models on Google Cloud (Google managed)
- Microsoft Foundry

The feature is also eligible for zero data retention (ZDR). That eligibility carries a condition: restrictions apply to Covered Models.